**Troubleshooting: surprises when switching to or from Claude Mythos 5**

*A corpus of 700k words was expected to fit in a 1M-token window.* The estimate probably came from an older ratio. Models before Claude Opus 4.7 fit about 750k words per 1M tokens. The tokenizer introduced with Claude Opus 4.7 is the current one, and it fits roughly 555k words or 2.5M Unicode characters in that space. Size inputs for Claude Mythos 5's 1M-token context window with the smaller figure.

*The design calls for a synchronous reply longer than 128K tokens, or for image output.* Claude Mythos 5 returns at most 128K tokens on the synchronous Messages API. It accepts images alongside text as input, but what it produces is text.

*Older code sets a thinking budget.* The `budget_tokens` setting belongs to extended thinking, the manual mode of earlier models. Claude Mythos 5 instead has always-on adaptive thinking, in which the model determines how much to think and the effort parameter steers it.

*Effort changed after swapping models, though nobody set it.* Defaults on the Claude API vary. Claude Mythos 5 and Claude Fable 5.2 start at `high`. Claude Opus 5.6, Claude Sonnet 5.6 and Claude Haiku 5.5 start at `medium`, even though all five share the same 1M context and 128K output limits.

*The bill moved after the swap.* Per million input and output tokens, Claude Mythos 5 is $10 and $50, Claude Opus 5.6 is $4 and $20, Claude Sonnet 5.6 is $2 and $10, and Claude Haiku 5.5 starts from $0.10 and $0.50.